Kwame runs volunteer programs at a mentoring charity. He doesn't touch the donor database. His days are spent in Gmail, Google Drive, Slack and Asana, and he assumes a charity-focused version of Claude only works with fundraising software.

Claude for nonprofits, available on the Team and Enterprise plans, reaches further than its nonprofit connectors for Benevity, Blackbaud and Candid. A connector links Claude to an outside tool, and additional ones include Microsoft 365, Gmail, Google Drive, Asana, Slack and HubSpot.

All four of Kwame's daily tools are on that list. A colleague in communications who works in HubSpot and Microsoft 365 is covered too. To see everything available, Kwame opens the connector directory, which is where he can browse connectors and connect the tools his team uses.